**What happens to Claude's findings after a monitoring run**

A dismissed finding still has a use in Claude Academy's AI-native SDLC playbook: it tunes the bands that define a metric's normal range, cutting noise. Findings that are not dismissed are fixed now or scheduled, and those that face the product go to the product owner. Once a fix has shipped, the incident gets its own eval (from the continuous evals play) as protection against similar issues. The fix, schedule or dismiss decision is the loop's triage step, owned by the on-call engineer or service owner.